Deleting an agent in Claude Managed Agents (beta) has a delayed effect on a scheduled deployment that runs it on a cron schedule. The deployment is not archived by the delete operation. At the next scheduled trigger, the platform detects that the agent is missing and archives the deployment, which is terminal. That trigger writes no deployment run record, and no sessions are created from then on.